A machine learning engineer has a dashboard of overall scores for her agent, yet it keeps failing one routine job and the numbers do not say why. Ramp CTO Rahul Sengottuvelu told Anthropic's Boris Cherny in Office Hours that Ramp has tried to focus more on studying individual traces, the steps an agent took in a single run, and less on aggregate benchmarks. He granted that benchmarks give a lot of information across models.

His method starts from the idea that there is usually a "correct trace." The team asks what command the model should have run in this scenario and why it did not get there. The cause might be a context issue, or the model might lack access to the right tool. Applied to the failing job, the engineer would open one run, name the command she expected, and check those two causes.